**Troubleshooting workspace rate limit calls in the Rate Limits API**

These entries cover the workspace endpoints of the Rate Limits API, part of the Claude Admin API. An override means a limit value stored on a workspace instead of inherited from the organization.

*Requests are still held to the old limit after an update.* A change takes effect within about an hour. The previous values keep limiting the workspace's requests until it does.

*A list call made right after an update shows the old numbers.* The list may not reflect the change yet. Check the update response, which includes the changes the request made even when an immediate list request doesn't.

*A limiter type vanished from the update response, or `limits` came back empty.* The update returns the group's entry (`type` is `workspace_rate_limit`), shaped like one entry of the workspace list's `data`, and it reports only overrides that remain. A cleared type is left out, and an empty `limits` means the workspace no longer overrides anything on that group.

*Sending `null` made no difference.* A `null` value clears an override so the organization's value applies again. When that limiter type had no override, clearing it changes nothing. To store a value, send an integer of zero or more.

*The list call returns 400 after adding `include_inherited`.* On `/v1/organizations/workspaces/{workspace_id}/rate_limits`, this optional parameter must be a boolean. Pass `true` to read overrides and inherited values together; omitting it means `false`, which returns overrides only.

*The organization runs on Claude Platform on AWS.* Setting workspace rate limits is not available there.